When a product launch wraps up, a program manager asks what would be lost by taking Claude's setup out of the launch's Slack channel. Remove Slack Channel, a Claude Tag endpoint in Anthropic's beta API, does the removal:

```
DELETE /v1/organizations/claude_tag/slack_channels/{id}
```

Deletion happens in two stages. The channel's stored settings and its Bundle Targets go at once. Afterwards, in the background, the channel's sessions and their transcripts, its memory, its routines and the artifacts published from it are deleted. Nothing on that list can be restored. The Slack side is not touched: the channel itself and the messages in it remain unchanged, so the launch discussion stays where the team left it.